**Q: Our Claude Code setup is finished: we wrote CLAUDE.md and our skills months ago. When Claude slips up now, we just correct it in chat. That's the intended approach, isn't it?**

Not for repeat problems. The triggers that tell you to add a Claude Code extension also tell you when to update one you already have. A repeated mistake or a recurring review comment calls for an edit to CLAUDE.md, the persistent context loaded in every conversation, rather than a one-off correction in chat. Skills, the markdown files that hold your knowledge, workflows, or instructions, follow the same pattern: a workflow you keep tweaking by hand is a skill that needs another revision.